A support-desk developer has two lookups for customer accounts in her MCP server. One takes an internal ID and the other takes an email address. Support agents usually have only the email, and she wants Claude to reach for the right lookup.

The `build-mcp-server` skill, from the `mcp-server-dev` plugin in anthropics/claude-plugins-official, covers this in its tool-design reference under disambiguating siblings. When two tools are similar, each description should say when to use the other one. The reference treats the description as the only thing Claude reads before deciding whether to call a tool, so the pointer belongs there. Its example pair reads:

```
get_user      — Fetch a user by ID. If you only have an email, use find_user_by_email.
find_user_by_email — Look up a user by email address. Returns null if not found.
```

She rewrites her ID lookup the same way, naming the email tool in its description.